**Telling streamed text from streamed citations**

A handler that switches only on the event name cannot distinguish words from references in a streamed Claude API response with citations enabled. Both arrive under one event type. In an example stream, the message starts, a block starts, a piece of text arrives, a citation arrives, the block stops and the message stops. The named events are `message_start`, `content_block_start`, two deltas, `content_block_stop` and `message_stop`. The text delta is marked `text_delta` and the citation delta is marked `citations_delta`, yet each is wrapped in the shared event `content_block_delta`.

```sse
event: content_block_delta
data: {"type": "content_block_delta", "index": 0,
       "delta": {"type": "text_delta", "text": "According to..."}}
```